A new hire at a laundromat chain is extending a machine-usage reporter and finds three dated names for Claude's sandbox. She can't tell whether they are rivals or steps. They are steps: each current version of the Claude API's code execution tool builds on the one before.

- `code_execution_20250825` gives Claude Bash commands and file operations.
- `code_execution_20260120` adds REPL state persistence and programmatic tool calling, in which code inside the sandbox calls the request's other tools.
- `code_execution_20260521` runs the same runtime as `code_execution_20260120`, and differs in its tool description.

Moving the reporter to a later type therefore keeps the Bash and file abilities it already uses. Claude Haiku 4.5 is the exception for the additions: it has neither programmatic tool calling nor REPL state persistence, so both newer versions behave like `code_execution_20250825` on it.